Drone surveys of quarries produce enormous image tiles, and a mapping firm plans to run dozens of agent sessions over them on one host. During capacity planning, the engineer asks what caps each session's storage.

Nothing does. In a Docker Compose deployment of self-hosted Claude Managed Agents, each session has its own `/workspace` volume. These volumes have no size limit and share a disk with the database. Enough tiles can fill that disk and stop the database.

The engineer should monitor that disk and free space when it runs low. This command shows the size of each volume:

```bash
docker system df -v
```

When clearing space, never run `docker volume prune --all` on the host, because it deletes the files of live sessions that are between turns.